Museum visitors type questions into a kiosk that answers with Claude. The kiosk's waiting screen consists only of whatever status text the stream supplies. For some questions several lines scroll by, and for others the screen stays empty until the answer begins, so visitors tap the button again.

The status text comes from thinking titles, short lines that say what Claude is working on while it thinks. They are in beta on the Messages API and require a streamed request, `thinking.display` set to `"titles"`, and the `thinking-display-titles-2026-12-01` beta.

A thinking block can have several titles or none, so the kiosk can't count on receiving one. The fix lives in the interface: show the kiosk's own indicator, such as a spinner, as soon as the question is sent, and keep it until a title arrives. After that, display the latest title.